With `--debug` set, the `ant` CLI for the Claude API sends its dump of the HTTP request and response to stderr, the standard error stream. The dump does not go to standard output. A shell redirection of stderr therefore captures the HTTP trace in its own file, apart from whatever the command writes to standard output.

```bash
ant --debug models list 2> http-trace.txt
```